**Worked example: drafting job descriptions in a Claude project**

A hiring manager writes several job descriptions each quarter and wants them to sound like the team, not like a generic listing. A Claude project, a workspace with its own uploaded documents and instructions that apply to every chat in it, fits this work as a job description generator.

She limits the project to that one task. Rather than building a single project for all of her management work, she starts with job descriptions, knowing she can add more content later if the scope grows.

Into the knowledge base go three kinds of documents: past job descriptions, team charters and internal headcount request documents. Together they give Claude what it needs to draft descriptions that reflect the team's actual work and culture.

Next come the project instructions. Her first attempt reads "Write good job descriptions." That is too vague, and vague instructions give inconsistent results. She replaces it with something specific: "Follow the structure of our past job descriptions, describe responsibilities using the team charter, and use a professional but conversational tone."

When a new role opens, she points Claude at the relevant file by name: "Based on the headcount request for the data analyst role, draft a job description." Mentioning a specific document this way helps Claude focus its search, the same way a question like "Based on our Q3 report, what were the top customer concerns?" directs attention to one report. She then works with Claude to refine the draft.